A hardware store's stock bot is asked whether product MUG-7 will sell out before a reorder lands. It prints "I'll start with the product record," shows a lookup for MUG-7, and exits. The developer suspects a truncated reply.

The reply is complete. When a model such as claude-opus-5-6 needs a tool, the Claude Messages API response ends with the tool call, a `"tool_use"` block, and contains no final answer yet. A program that sends one request stops there.

The application needs a loop. It runs each call, returns the result, and sends the conversation again. In Python, the loop appends `response.content` to `messages` as an assistant message, then appends a user message of `"tool_result"` blocks. It continues while `response.stop_reason` is `"tool_use"`. For the stock question, this takes three requests: one calls for the product, one calls for the supplier, and one gives the answer.